**Inputs for a risky custom tool**

A risky custom tool, in a Claude Managed Agents (beta) session with async tools, should take the values for its step from your own records and not from the agent. Async tools let the agent call the tool from a script, so keep what the call supplies narrow. A refund tool shows the pattern: it accepts only the refund's ID, then looks up the payee in your records.